Reading the HTTP headers of a Claude API response, or other metadata about that response, takes a small change to the call in the Anthropic Python SDK. Where you would normally write `client.messages.create(...)`, route the request through `.with_raw_response`. The example below sends a message to `claude-opus-5-6` this way and pulls out the `request-id` header.

```python
raw = client.messages.with_raw_response.create(
    model="claude-opus-5-6",
    max_tokens=1024,
    messages=[{"role": "user", "content": "Hello"}],
)
request_id = raw.headers.get("request-id")
```